**Claude apps gateway spend limits**

Spend limits are a feature of the Claude apps gateway that caps how much each developer can spend through the gateway in a given day, week, or month. An administrator sets the caps through the gateway's admin API, and the gateway enforces them live on inference requests. A cap can target one developer, a group, or the whole organization, which puts a ceiling on use of a credential that everyone shares. A developer who passes a cap receives `429` responses on their following requests.